A support lead at an education company sorts incoming complaints about the app teachers open inside Zoom. One says the panel is empty, another says a feature is unavailable, and a third says sign-in keeps going in circles. She wants to tell developers where to look for each.

The fast decision tree in the Zoom Apps SDK preflight runbook, part of the partner-built Zoom plugin in the anthropics/knowledge-work-plugins repository, maps each symptom to its likely area. A blank panel points to the domain allowlist, HTTPS or CSP headers. An unavailable API points to the wrong running context, meaning where in the Zoom client the app is open, or to a capability that was not granted. An OAuth loop or failure points to a redirect, state or scope mismatch.

With that mapping, she tags the first ticket for allowlist, HTTPS and CSP review, the second for context and capabilities, and the third for redirect, state and scopes.